# Worked example: getting prompt suggestions from Claude Code in print mode

A developer drives Claude Code from a script with `-p` (print mode) and wants the suggested follow-up prompts that interactive sessions display. The first attempt produces none:

```bash
claude -p "Summarize the failing tests" --output-format stream-json --verbose
```

Print mode generates no suggestions unless asked. Adding `--prompt-suggestions` opts in:

```bash
claude -p "Summarize the failing tests" --output-format stream-json --verbose --prompt-suggestions
```

Now Claude Code emits a `prompt_suggestion` message after every turn that generates one. The script still has to tolerate its absence: very short conversations and cold prompt caches are skipped in print mode too, so one brief query like this can finish with no such message.

## How interactive mode differs

Interactive sessions skip suggestions for reasons of their own. A cold prompt cache causes a skip because generating the suggestion would add unnecessary cost. Other skips occur in plan mode, after a response that ended in an error, and, in some sessions, after the conversation's first turn. In an agent team, the lead's session shows suggestions, while teammates' sessions omit them by default.

Some interactive sessions start with the feature off altogether. If a session doesn't fetch feature flags, for instance on a third-party provider or through a Claude apps gateway, suggestions are off by default and `/config` shows no **Prompt suggestions** toggle. A first session after installing or upgrading behaves the same way if its flags haven't arrived yet.